# How to Make a Zoom API Step Optional

This procedure uses `executeWithDegradation(operations, accessToken)`, a sample backend function from the authorization-patterns reference in the partner-built Zoom plugin for Claude (anthropics/knowledge-work-plugins). It lets a chain of Zoom API calls carry on when the OAuth token lacks the scopes, or named permissions, for a step that is not essential.

**1. Decide which steps are essential.** In the example chain `meetingWithOptionalRecording`, `getMeeting` is required and needs `meeting:read`, while `getRecordings` is optional and needs `recording:read`.

**2. Mark the optional step.** Set `required: false` and read earlier output from the previous results. The example finds the `getMeeting` entry and hands the meeting's `uuid` to `getRecordings`:

```javascript
{
  name: 'getRecordings',
  required: false, // Optional - won't fail chain
  requiredScopes: ['recording:read'],
  execute: async (token, prev) => {
    const meeting = prev.find(r => r.name === 'getMeeting').data;
    return getRecordings(meeting.uuid, token);
  }
}
```

**3. Choose `requiredScopes` with the check in mind.** The function calls `getTokenInfo(accessToken)`, splits `tokenInfo.scope` on spaces to get `tokenScopes`, and evaluates `op.requiredScopes.every(scope => tokenScopes.includes(scope))` for each operation in turn. One absent scope is enough to make the operation unpermitted.

**4. Pass the chain and the token to the function.** With a token that lacks `recording:read`, only the recordings step is dropped. The function logs a warning from the template `Skipping ${op.name}: insufficient permissions`, which here reads "Skipping getRecordings: insufficient permissions", and goes on with the rest of the chain.

**5. Look for skipped entries in the returned array.** An optional step that could not run is recorded with its `name`, `skipped: true`, `reason: 'insufficient_permissions'` and `required_scopes`, which holds the step's `requiredScopes` array.